**A first-week conversation about Claude Mythos 5**

A new engineer joined a security team that has verified access to Claude Mythos 5, and she brought her questions to a senior colleague.

"I want to read how this model was tested for safety. Is there a report for Mythos alone?"

"Look for one that names two models," he said. "A system card is the document where Anthropic sets out safety evaluations. Claude Mythos 5 shares its card with Claude Fable 5, and the address is https://www.anthropic.com/claude-fable-5-mythos-5-system-card. They are the same model, with identical specifications and pricing, but Mythos 5 goes only to organizations verified through Anthropic's verification programs, such as the Cyber Verification Program."

"So it's purely test results?"

"No. It also records the deployment decisions that were made for Claude Fable 5 and Claude Mythos 5, so you get evaluations and decisions together."

She opened the team's configuration next. "Here the model is `claude-mythos-5`, but the Amazon Bedrock setup says `anthropic.claude-mythos-5`. Is one of them a typo?"

"Both are right. The Claude API, Microsoft Foundry and the two Claude Models on Google Cloud options, Google managed and Anthropic managed, all take `claude-mythos-5`. Amazon Bedrock uses the form with the `anthropic.` prefix."

"People here also say 'alias' and 'pinned snapshot', and I can't tell how those relate to an ID."

"Those are the three parts of Claude model naming: model IDs, aliases and pinned snapshots. Read 'Model IDs and versioning' at https://platform.claude.com/docs/en/about-claude/models/model-ids-and-versions, which explains how each one works, before you edit any model string."